The message prefix `model: <id>` on a Claude API `not_found_error` (HTTP 404) is ambiguous. It appears when no such model exists, and it appears in the same form when the model exists but the organization cannot use it. The API does not reveal a model's existence to callers who cannot use that model. Calling `GET /v1/models` shows which models the organization does have.